**Q: Need to list our org's connectors and see which roles can do what with each. Endpoints?**

Three `GET` endpoints in the beta Claude API cover an organization's Connectors:

```
GET /v1/organizations/connectors
GET /v1/organizations/connectors/{connector_id}
GET /v1/organizations/connectors/{connector_id}/rbac_roles
```

The first, List Connectors, returns the organization's Connectors with the most recently added one first. The second, Get Connector, retrieves one of the organization's Connectors by its ID. The third, List Connector RBAC Roles, answers the question about roles: it lists what each of the organization's RBAC Roles grants for that one Connector. To review roles across several Connectors, list them first and then call the `rbac_roles` path for each `connector_id`.